**An Entra token that has `oid` but no `groups` or `roles`**

A decoded Microsoft Entra ID access token showing `oid` and no membership claims reflects the default behavior: `oid` always appears, while `groups` and `roles` have to be turned on. A Claude Desktop bootstrap server, the self-hosted endpoint that picks each user's configuration, gets them once an admin either defines **App roles** and assigns users through **Enterprise applications**, or enables the groups claim in App registration → **Token configuration**. Okta's counterpart is a filtered `groups` claim on a custom authorization server whose audience the bootstrap server validates.